**Q: Odd one: I fetched the same long-running local session from the Claude Compliance API twice, weeks apart, and `created_at` moved forward. Isn't a creation time supposed to be fixed?**

For a local session, `created_at` is not a fixed creation time. It is the timestamp (RFC 3339, UTC) of the session's first retained inference call. When a session's activity spans the child organization's retention boundary, calls older than the boundary are no longer reflected, so `created_at` becomes the timestamp of the earliest call still retained.

That value is always strictly after the boundary and is never the boundary itself, because it marks an actual call. If every call in the session ages out, retrieving the session returns 404.